A fintech startup's five engineers take turns reading each pull request for security bugs, and Ingrid, the CTO, wants that check automated.

The Claude Security plugin for Claude Code offers a GitHub Actions job. On a pull request it scans the change, posts a review with suggested fixes, and can block the merge. It can also scan the full repository on a schedule.

Ingrid must first ask whether she trusts every person who can push, because the job belongs only in such repositories. Whoever adds text or code to a pull request's branch can steer the scan, get it to execute that code, and cause model requests billed to the job's credential. Pull requests from forks make the job fail by default. In a public repository, its output can also disclose a live vulnerability.